**Seeing information as a visual inside a Claude conversation**

When numbers or a process would be clearer as a picture, you can ask Claude to draw them in the conversation you already have open. It can produce a chart, a diagram, or an interactive visual directly in the conversation. This ability belongs to unified Claude, where chat and Cowork share a single conversation. Pro, Max, and Ultra subscribers can have the unified experience, as can Team and Enterprise members whose organization has turned on **Chat and Cowork unified**.